A `401` or `403` on a request to the Anthropic API, sent directly or by way of an LLM gateway, makes Claude Code fetch a fresh credential from your helper command. From v2.1.246, Claude Code also acts ahead of the request: if the cached value is a JWT whose expiry passed after the helper generated it, the command runs again first. Neither trigger applies if `ANTHROPIC_AUTH_TOKEN` is set or if the helper's output isn't the credential being sent. The helper command is the one configured in `apiKeyHelper`.